**Could someone show me a curl command for updating a Claude API telemetry destination? I tried `-d '{}'` as a test.**

An empty body isn't enough, because the update needs at least one field to change. This call renames a telemetry destination (an organization's OpenTelemetry export endpoint):

```bash
curl https://api.anthropic.com/v1/organizations/telemetry_destinations/$DESTINATION_ID \
    -H 'Content-Type: application/json' \
    -H 'anthropic-version: 2026-10-21' \
    -H "Authorization: Bearer $ANTHROPIC_API_KEY" \
    -d '{"display_name": "Production traces"}'
```

Set `DESTINATION_ID` to the destination's ID (`tdst_...`) and `ANTHROPIC_API_KEY` to your key. The method is `POST`. Other fields you can put in the JSON body are `endpoint_url`, `headers`, `state`, `traces` and `workspaces`.